Forty lines of hand-rolled HTTP code sit in a comic-book cataloging app: they attach the API key, retry on failure, and post to a Claude API path that has no matching method in the `anthropic` gem.

The Anthropic Ruby SDK can replace that code with `anthropic.request`. This method makes requests to undocumented endpoints while retaining the benefit of authentication, retries and so on, which is what the home-made version was rebuilding.

```ruby
anthropic = Anthropic::Client.new
response = anthropic.request(
  method: :post,
  path: '/undocumented/endpoint',
  query: {"dog": "woof"},
  headers: {"useful-header": "interesting-value"},
  body: {"hello": "world"}
)
```

`method:` sets the HTTP verb, here `:post`, and `path:` names the endpoint. The `query:`, `headers:` and `body:` arguments carry the query parameters, request headers and request body. The path and values above are placeholders for the app's real ones.